**Q: I thought only editing the prompt text could invalidate a Claude API prompt cache. Our text is frozen. Is there anything else to audit?**

Quite a lot, and much of it is request settings. Check your loop for these mid-task cache-breakers:

- dynamic content placed above a cache breakpoint
- `thinking` or top-level `effort` changing between requests; treat either as starting the cache over
- a structured-output format being set or changed
- `speed` being switched
- a task budget changing mid-task
- context editing, where every pass breaks the cache
- a thinking block that the API drops, which changes the messages cache from that block onward
- a model switch mid-conversation, because caches are per-model

Frozen prompt text leaves all of the settings-related items on this list open.